# Why a project's scheduled task didn't run

If a scheduled task in Claude Desktop on third-party (3P) stayed idle and its **History** mentions a pause, or a one-time task was switched off without ever running, the project's state explains it. A one-time task due on Monday, for example, is turned off when the project is resumed on Thursday, because it's more than a day overdue. Both results come from the project pause, which users have in version 20.3155.0 or later for projects with a project chat, and which holds the project's scheduled tasks until the user resumes it.